# Worked example: analyzing NVDA on the research desk

This example follows Act 3, "One company, done properly", of the research-desk workshop for Claude Managed Agents in Anthropic's cwc-workshops repository. A filing analyst agent studies one company, a grader checks the work, and the findings are saved to shared memory.

**Give the session its memory.** TODO(workshop-5) in `src/lib/analysis.ts` runs when the analyst session is created. It attaches the desk memory as a `memory_store` resource with `read_write` access and mount instructions. In the workshop's words, memory "isn't a separate API the agent calls; it's a filesystem the session is born with."

**Define the outcome.** TODO(workshop-6) in `src/lib/sessions.ts` starts the work with a `user.define_outcome` event. An outcome is a statement of what done looks like, paired with a rubric that the platform grades against. The event carries three things: the task description, the rubric text and `max_iterations`. The workshop contrasts this with "send a message and hope", since here the grader holds the line.

**Run it.** Open the Scorecards tab, type `NVDA` and click **Analyze**. The progress card links to the session in the Claude Console, where three things are visible:

1. The specialists appear as threads.
2. The outcome kickoff appears along with the grader's `span.outcome_evaluation_*` events.
3. The agent writes `scorecard.json` and a memory note.

Once the run finishes, the validated scorecard appears in the table, and the Memory tab shows the note under `/companies/NVDA/`.

**Run it again.** Analyze `NVDA` a second time and read the new session's first events. The analyst finds the note it wrote earlier and updates it instead of starting over, which is the memory store at work.